**GitHub is connected to my Claude account, yet ultrareview says "Your connected GitHub account can't see acme/api". How can that be?**

Being connected isn't the same as having access. When you run `/code-review ultra <PR#>` or `claude ultrareview <PR#>` in Claude Code, the error `Your connected GitHub account can't see <owner>/<repo>` means the account linked to your Claude account can't read that pull request's repository. The cloud clone would fail, so the launch is refused.

The usual causes are that the Claude GitHub app isn't installed on the owner, that the app wasn't granted this repository, or that a different GitHub account is connected. Web-connected accounts need the app for private repos.